At a university's administrative office, staff who want to try an AI tool must pass a request through four committees, and most give up. The operations head is asked to recommend what to fix.

Seth Hain, SVP of R&D at Epic, the company behind MyChart, addressed this kind of obstacle at Anthropic's "The Briefing: Enterprise Agents." After telling enterprise leaders who are new to AI to spend time with it personally, he gave a second piece of advice: look closely at governance processes and make sure they contain no unnecessary roadblocks. He summed up both points in one line: "Start with leadership, and open the door to exploration." Hain had described how Epic itself gave everyone the ability to explore AI, and over half of Epic's Claude Code usage came from non-developers.